**Planning memo: which cost cuts on the Claude Platform give up pass rate**

Cost levers on the Claude Platform come in two kinds. Free wins, such as prompt caching and trimming unneeded tokens, reduce spend without touching quality. Tradeoffs, such as effort level and multimodel architectures, exchange cost for intelligence. Two Anthropic measurements put numbers on each kind. They used different workloads and models, so the percentages should not be added together.

**Free wins: issue triage on Claude Sonnet 5 (August 19, 2026)**

- Running the 20-issue job with caching off cost $3.36 USD. Prompt caching plus input trimming (image resizing and tool search) cost $0.42 USD, which is 88% lower.
- Trimming's own share, measured against caching alone, was 26% on that job (from $0.57 USD) and 21% on a long variant, where a run fell from $1.38 to $1.09 USD.

**Tradeoffs: 134 coding tasks on Claude Managed Agents (October 21 to 23, 2026)**

Each option is compared with Claude Opus 5.5 working alone at `medium` effort, its default.

| Change | Cost | Attempts passed |
| --- | --- | --- |
| Claude Haiku 5.5 subagents, no added prompt | 30% less | 3.3 points fewer |
| Claude Haiku 5.5 subagents, delegation system prompt | 32% less | 4.2 points fewer |
| Claude Opus 5.5 alone at `low` | 62% less | 9.1 points fewer |

A subagent here is an agent that the Claude Opus 5.5 orchestrator delegates work to. The costs omit an extra check that the evaluation applied to tool calls. With that check counted, the saving for the prompted configuration is 27%. The `low` comparison was added after the runs.

**Proposed order:** Enable caching and trimming first, then test effort and subagents on our own tasks, recording pass rate next to cost.